**`no matches for kind "SandboxTemplate"` on GKE. Retrying `helm upgrade` gives the same result. Can I reinstall right away?**

For the self-hosted Claude Managed Agents sandbox chart, that error means GKE removed the `v1alpha1` Agent Sandbox API before you switched this environment to `v1beta1`. Reinstalling the chart is the fix, but only once the cluster stops listing `v1alpha1`:

```bash
kubectl api-versions | grep agents.x-k8s.io
```

The requirements of the `v1beta1` move also apply:

* A server already on the latest release
* That release's archive, with its images pushed
* Helm 3, or Helm 4.1.1 or later
* Cluster administrator rights
* Automated sync, such as Argo CD's, turned off until its source matches your changes

Rehearse on a staging cluster if you can. No session gets a sandbox until the reinstall is done.